**Zoom's two OAuth URLs**

Zoom's OAuth URLs are split between two steps, and the team-chat skill of the partner-built Zoom plugin for Claude warns that the split is easy to mix up. The authorize step uses:

```
https://zoom.us/oauth/authorize
```

The token step uses the following URL, and it does so for all grant types:

```
https://zoom.us/oauth/token
```